When a contributor to Anthropic's claude-tag-plugins project learns of a fact or circumstance that would make their representations in the contributor agreement inaccurate, they have agreed to tell Anthropic, PBC. The duty covers inaccuracy "in any respect" and applies to whatever the contributor becomes aware of. It appears as Section 8, headed "Notification", in the project's Individual Contributor License Agreement v2.2, stored in the repository as CLA.md.